**Did the session stop early? Checking an idle event in Rust (Managed Agents)**

Suppose a Rust service marks each Claude Managed Agents (beta) run as cut short or not. An early stop, such as one caused by a refusal, is visible on the event that reports the session going idle. The general reason comes from `idle.stop_reason.kind()`. For the early-stop case, the service unwraps an optional field of `SessionStatusIdle` and calls `kind()` on its contents. That field is `stop_details`.

```rust
// Event = BetaManagedAgentsStreamSessionEvents
if let Event::SessionStatusIdle(idle) = event {
    if let Some(details) = &idle.stop_details {
        eprintln!("Cut short: {} (reason: {})", details.kind(), idle.stop_reason.kind());
    }
}
```